**Q: Our OAuth app is Active. What exactly do I click to get the Continue with Claude option reviewed for our connector?**

Two things come before the click. Show the Claude button on your login page to everyone, not only to test users, and switch to your organization's default workspace in the Claude Console. Then submit the sign-in option, which is in beta:

1. Open the app from **OAuth apps**.
2. Go to its **Settings** tab.
3. Under **Connectors**, click **Submit for review**.
4. Select the connectors whose servers use this app.

Anthropic reviews the sign-in option in addition to the OAuth app, so an **Active** app doesn't replace this step. You can check the connector's status in the same place afterward.